`onCameraControlRequestReceived` is the `IMeetingVideoCtrlEvent` callback through which a Zoom Meeting SDK app receives camera control requests from other users. It carries the user's ID, a `CameraControlRequestType` and an `ICameraControlRequestHandler*`. With `CameraControlRequestType_RequestControl`, someone wants to control the local camera, and the app replies with `pHandler->Approve()` or `pHandler->Decline()`. With `CameraControlRequestType_GiveUpControl`, that user has released control of the local camera. The Zoom plugin's Windows Meeting SDK guide implements it like this:

```cpp
void onCameraControlRequestReceived(
    unsigned int userId,
    CameraControlRequestType requestType,
    ICameraControlRequestHandler* pHandler) override
{
    if (requestType == CameraControlRequestType_RequestControl) {
        pHandler->Approve();  // or pHandler->Decline();
    } else if (requestType == CameraControlRequestType_GiveUpControl) {
        // User released control of our camera
    }
}
```